# Study drill: what `decision: "block"` means on different Claude Code hook events

A Claude Code hook that exits 0 can print JSON with a top-level `decision` field. The field has a single value, and some events accept it next to another way of deciding.

```json
{
  "decision": "block",
  "reason": "Test suite must pass before proceeding"
}
```

**1. How does a hook approve an action with this field?**
It doesn't, because `"block"` is the only value. The hook omits `decision`, or exits 0 and prints no JSON.

**2. A `PreModelSwitch` hook returns it. What follows?**
The switch is cancelled. The hook could instead set `permissionDecision` to allow, deny, or ask in `hookSpecificOutput`, with a `permissionDecisionReason`.

**3. What about `PreSkillShellCommand`, which runs before a shell command in a loading skill?**
It accepts top-level `decision`, or `permissionDecision` and `permissionDecisionReason`. Either way, blocking is all this hook can do.

**4. An `Elicitation` or `ElicitationResult` hook returns it. Which action does it equal?**
Declining. The fuller form uses `hookSpecificOutput` with `action` (accept, decline, or cancel) and `content` for form field values.

**5. A `TeammateIdle` or `TaskCompleted` hook returns it. Does work stop?**
The reverse happens: the teammate keeps working, or the task stays open. Exit code 2 has the same result. Returning `continue: false` is what sends the teammate idle, though Claude Code ignores `continue: false` on a `TaskUpdate` call.